A home-brewing assistant saves the guidance that its agent gets from a second model, so the developer can review why a recipe was adjusted. She is about to upgrade the main model and assumes that the saved guidance will keep arriving as readable text.

In Claude Managed Agents (beta), the second model is the advisor, and what a client can read depends on which advisor model is used. With some advisor models, the full advice goes to the agent while the client receives only a placeholder.

The upgrade matters because the agent's model and the advisor's model must form a valid pair, or the API returns a 400 error. Her new model might pair only with an advisor of the placeholder kind. Because her code reads the advice, she should check how consultations work and which result variant she would get before she changes either the agent's model or the advisor's model.